A freelance developer has started letting an AI agent pull in skills written by strangers, and she worries that one of them could be harmful or could send her credentials somewhere they should not go. She wants to know whether anything in the Claude plugin marketplace is aimed at that worry.

GoPlus AgentGuard is a plugin listed there for this purpose. Its listing describes it as a "Security guard for AI agents" and names three things that it does: it "blocks malicious skills, prevents data leaks, protects secrets." Those claims come from the listing itself. They line up with her two concerns, since a harmful skill falls under the first and stolen credentials under the other two. The plugin's page is at claude.com/marketplace/plugins/goplus-agentguard, and it carries an "Add to Claude" link.